A junior associate must draft a to-do list of missing proof from a large chart and would rather not scroll through every row. The /claim-chart skill in Anthropic's claude-for-legal repository (litigation-legal plugin) adds a `_gaps` sheet to its Excel or Sheets output. That sheet lists every row in the `gap`, `needs-evidence` or `needs-discovery` state, along with what is still needed for each.

If the matter is a patent case, the workbook has two more sheets that appear in patent mode only. The `_claim-parse` sheet holds the element decomposition, meaning how the patent claim was broken into elements. The `_constructions` sheet records disputed terms and the constructions assumed for them. A civil element chart does not get those two, though both modes carry `_gaps` and the `_elements` sheet documenting where the elements came from.